# Sample Internal Policy: Rules for Linking Our Cloud Accounts to Anthropic

These rules cover linked cloud accounts, meaning AWS accounts, Google Cloud projects, and Azure subscriptions that we prove we administer so that our Anthropic programs can apply there. Each rule carries its reason.

**Rule 1. Count the slots before requesting a link.**
The default allowance is 10 accounts per cloud. Organizations linked together in Anthropic's Verification Portal draw on one shared 10, so count their accounts too. Once it is spent, the portal says "Account limit reached".

**Rule 2. Speak to the Anthropic account team first when data retention is involved.**
This applies when the account already has zero data retention (ZDR), when it holds a data retention exemption, or when we offer ZDR to our end customers.

**Rule 3. Start from AWS for EFS or ZDR on Amazon Bedrock.**
The path depends on the goal:
* Enterprise Frontier Safeguards (EFS): follow "Enterprise Frontier Safeguards on Amazon Bedrock".
* ZDR for end customers: follow "Set up ZDR for your end customers".
* ZDR for our company's own use: ask the account team how to start.

**Rule 4. Review a refresh as carefully as a new link.**
A refresh is for an account where Claude Platform on AWS or Claude Models on Google Cloud (Anthropic managed) was set up after linking. It verifies the account again and links the account's new Claude Platform organization to ours. We cannot reverse that link ourselves, so the requester checks for reasons to wait before clicking **Refresh**, exactly as before linking.